**Q: Say it's 3 a.m., the owner doesn't respond, Claude escalates, and nobody answers the escalation either. What does the on-call kit do then?**

Whatever your team chose in advance. The `oncall-setup` skill in Anthropic's oncall-kit has Claude ask, during Phase 2 (Interview), for the terminal step of the escalation ladder: what happens when the escalation itself goes unacknowledged. It names three possibilities:

- a repeat-page through the pager's escalation policy
- a post to a wider channel
- an explicitly accepted "unattended until morning" posture

The skill's requirement is that the ladder "must end somewhere deliberate". Leaving an issue until morning is permitted, provided the team has explicitly accepted that outcome.